# The `session` Skill in the Law-Student Plugin

Anthropic's claude-for-legal repository on GitHub includes a law-student plugin aimed at law students from 1L through bar prep. Among its skills, which are instruction files that Claude follows when invoked, is one named `session`. It runs a focused study session of N questions on a single subject. The questions can be MBE-style bar prep questions, essay prompts or flashcards. The skill also tracks how the student performs and updates the study plan.

The skill fits a specific situation: a student wants to drill a fixed number of questions and wants the plan to adapt afterward. Its description lists the kinds of requests that should trigger it: "run me 10 questions on [subject]", "do a session on [subject]" and "let's do 5 cards on [subject]".

A student can also call it directly as `/law-student:session`. The arguments follow this pattern:

```
<subject> <n> [--mbe | --essay | --flashcards]
```

`Evidence 10` and `Contracts 5 --essay` are both valid. When the subject or the count is absent, the skill has Claude ask for them: "What subject, and how many questions? (e.g., `Evidence 10` or `Contracts 5 --essay`.)"

Once it has a subject and a number, the skill loads the student's profile from this file:

```
~/.claude/plugins/config/claude-for-legal/law-student/CLAUDE.md
```

Three things come from that file: the student's jurisdiction, the exam format and the subjects in which the student is weak.